A product team wants every member to get the same answers from the team's project tracker when they ask Claude in their Slack channel. Wen, their admin, considers telling all fifteen people to link the tracker to their own accounts.

Claude Tag connectors fit better. An admin attaches these to a Slack channel, and they give everyone in the channel the same access. They use the account the admin set up for Claude in each service, so Claude reaches whatever that account can reach, whoever asks.

Personal connectors, the tools a user adds to their own claude.ai account, would instead serve only their owner, with that person's permissions. The two kinds work side by side: the channel keeps using the Claude Tag connectors Wen attaches, and each member can still allow their own personal connectors for their own requests.